**How to stream Claude's text from async Python code**

An async Python program streams from the Claude API with the same helper as a synchronous program, `messages.stream()`, called on an async client. Converting existing code takes three edits.

Begin with the synchronous version, which opens the stream in a `with` block and loops over `text_stream`, the sequence of text chunks:

```python
with client.messages.stream(
    model="claude-opus-5-6",
    max_tokens=64000,
    messages=[{"role": "user", "content": "Write a story"}]
) as stream:
    for text in stream.text_stream:
        print(text, end="", flush=True)
```

1. Replace `client` with an async client, here named `async_client`.
2. Change `with` to `async with`.
3. Change `for` to `async for`.

The result:

```python
async with async_client.messages.stream(
    model="claude-opus-5-6",
    max_tokens=64000,
    messages=[{"role": "user", "content": "Write a story"}]
) as stream:
    async for text in stream.text_stream:
        print(text, end="", flush=True)
```

The arguments `model`, `max_tokens` and `messages` stay as they were, and so does the `print` call.

Neither request has a `thinking` parameter, and that does not mean thinking is off. On Claude Opus 5 and later and Claude Sonnet 5 and later, leaving `thinking` out gives adaptive thinking, so both Claude Opus 5.6 requests above run in adaptive mode. The response can therefore hold more than text: Claude may return text, thinking blocks or tool use. Code that has to treat those kinds differently iterates the stream object itself (`for event in stream:` in the synchronous form) and branches on `event.type`.